**Knowing which Managed Agents tool calls are still open**

To tell open tool calls from answered ones, a Claude Managed Agents client matches results to the calls that produced them. The Python reference loop for custom tools (beta; Python 3.11+, `anthropic` 2.19.0+) closes a call through one of three pairings: `custom_tool_use_id` on `user.custom_tool_result`, `tool_use_id` on `agent.tool_result`, or `mcp_tool_use_id` on `agent.mcp_tool_result`. The calls themselves were recorded earlier, when the session emitted `agent.custom_tool_use`, `agent.tool_use` or `agent.mcp_tool_use`.

```python
if event.type == "agent.mcp_tool_use":
    calls[event.id] = event
elif event.type == "agent.mcp_tool_result":
    states[event.mcp_tool_use_id] = "closed"
```